Élodie runs training sessions from Montréal and wants her Zoom transcripts in Canadian French. Her developer needs the number for that language, and asks what applies when none is chosen.

Zoom RTMS, the protocol that sends meeting media such as transcripts to a client, identifies languages with the `RTMS_TRANSCRIPT_LANGUAGE` enum. In the RTMS data types reference of the Zoom plugin for Claude (anthropics/knowledge-work-plugins), French (Canada) is 12, `LANGUAGE_ID_FRENCH_CANADA`, separate from French (France) at 13. The default is 9, `LANGUAGE_ID_ENGLISH`, and -1, `LANGUAGE_ID_NONE`, stands for none or auto-detect.

The 37 languages run alphabetically from 0 (Arabic) to 36 (Vietnamese). They include 2 Cantonese, 4 Chinese (Simplified), 5 Chinese (Traditional), 14 German, 16 Hindi, 20 Japanese, 21 Korean, 25 Portuguese and 28 Spanish. With `enable_lid: false` in the transcript handshake, RTMS stays on the requested `src_language` and does not switch automatically.